Before deciding where to teach AD-AS equilibrium, a graduate instructor has been flipping between tables of contents in several macroeconomics books. The dependency graph that Claude draws from an attached syllabus puts that comparison one click away. The graph maps how course topics build on each other, and clicking any topic opens a panel with three things: what comes before the topic, what it unlocks, and how the major textbooks handle that same spot in the sequence. For macroeconomics those include Mankiw and Blanchard. He attaches his syllabus, asks Claude which topics depend on which, and clicks AD-AS equilibrium to read its prerequisites and the textbook orderings. Each ordering choice gets a second opinion this way.